Usage accounting for the tool search tool in the Claude API happens through input tokens. The tool, which finds tool definitions and loads them into Claude's context, is not metered as a separate server tool, so `usage.server_tool_use` in the response contains no field for it. Each definition that a search brings into context is counted in input tokens, exactly as a tool definition loaded up front would be.